A team that wants a fast move to cheaper infrastructure can carry its COBOL over untouched, though the code stays as hard to maintain as before; this is rehosting. Restructuring the code while its behavior stays the same is refactoring. Converting it into Java, Python or another modern language is rewriting, and adopting a commercial product in its place, where a suitable one exists, is replacing. These are the four approaches to COBOL modernization that Anthropic's article on the subject sets out.